A founder running a small pet supplies store dislikes status reports that end with a dozen open questions. He has had a helper agent absorbed into his main assistant and wants one clear thing to answer. The check-in after a fold in Anthropic's single-agent-loop-kit, where a fold turns a subagent into a skill and tools in the main agent, ends with exactly one question:

"Keep it and go on to <next item>? keep and go on / keep and stop / fix / revert"

The placeholder stands for the next item on the worklist. The kit puts the question this way because the agent only recommends, while the person decides. After the founder answers, the item is ticked in `PLAN.md` with the numbers and his decision.